**Pressing Enter in a mod's text field doesn't start a turn**

A user can type into a field drawn by a Claude Code mod, press Enter, and see no turn begin. This is the expected behavior of the `Input` element. The following JavaScript callback adds a note and redraws, and nothing more happens:

```javascript
onSubmit: async (value) => {
  notes = [...notes, value.trim()]
  $.ui.invalidate('ui.render')
},
```

That suits a pane such as a notes list, where the text is data for the mod. If the submission is meant to start a turn, the callback must call `$.prompt.submit`.